**`entra_scope requires graph_client_id`**

This Claude Office add-in error means that `entra_scope` was set without `graph_client_id`. The debug command of Anthropic's claude-for-msft-365-install plugin explains the reason: custom-scope access tokens must be issued by the customer's own Entra app, not the default one. The fix is to set both parameters. The build script also rejects a configuration that has `entra_scope` but no `graph_client_id`.